Chioma's team no longer needs one of the two headers it sends to its trace collector. She deletes the line from the Terraform file and wonders how the change reaches the live destination, since Terraform doesn't keep the header values.

For `anthropic_telemetry_destination` in the Anthropic Terraform provider, adding, changing or removing a header takes two edits: the `headers_wo` map and `headers_wo_version`. The version can be any number, and what matters is that it changes. The provider then sends every configured header to the API in place and removes the others. The version number itself is not sent to the API.

```terraform
headers_wo         = { authorization = "COLLECTOR_CREDENTIAL" }
headers_wo_version = 3
```

With the version moved from 2 to 3 and a real credential in place of the placeholder, the apply sends `authorization` and removes the header she deleted.